`platform.claude.com/data-controls/privacy` is the Claude Console address of the Data privacy page, where organization admins with the HIPAA management permission find the **HIPAA compliance** card for enabling HIPAA readiness on the Claude API. The address may open a different page, and in that case the card is on the page that opened. Should that page have a dropdown menu at the top and show no card, select **Organization** from the menu.